**Settings that sit outside the seat type in Claude Enterprise**

A seat type is the kind of seat assigned to a member of a Claude Enterprise organization. In the migration that Anthropic runs from Standard and Premium seats to the single usage-based Claude Enterprise seat, that assignment changes for everyone, while the organization itself, including its ID and UUID, stays the same. Several parts of an organization's setup are left as they were.

Single sign-on (SSO) configuration and domain verification are two of them. Both are org-level settings: they belong to the organization as a whole. Renaming Standard and Premium seats to Claude Enterprise leaves them completely unaffected, so an admin has no SSO setup to redo and no domain to verify again on account of the migration.

The Compliance API is another. It does not reference seat types at all. An organization's Compliance API access carries on after its seats convert, and every Compliance API key that existed before the migration continues to function afterward. The seat type change gives no reason to replace those keys.

SCIM provisioning, which syncs user accounts from an identity provider (IdP), is the identity feature that does need attention. Before migrating, an organization that uses SCIM should confirm that all its Claude Enterprise users are listed in the IdP. If group mappings are enabled, their labels may need updating afterward so that group assignments reference the new seat type.

Unchanged settings do not mean uninterrupted service. There is a disruption at the time of transition, and users may not be able to access Claude while Anthropic moves the organization to the new consumption model.